Every endpoint page that a technical writer produces has to follow the house rules packaged in her team's Claude Code plugin. She wants the shortcut she types to pull in those rules each time.

According to the command-development skill of the plugin-dev plugin, a slash command can use a plugin skill for specialized knowledge by mentioning the skill's name, which triggers its invocation. The skill must exist in the `plugin/skills/` directory. The command should also document the skill's purpose and explain what it provides, as this example does:

```markdown
---
description: Document API with standards
argument-hint: [api-file]
---

Document API in @$1 following plugin standards.

Use the api-docs-standards skill to ensure:

- Complete endpoint documentation
- Consistent formatting
- Example quality
- Error documentation

Generate production-ready API docs.
```

The line "Use the api-docs-standards skill" supplies the name, and the list beneath it states what the skill is there to ensure.